At `.verity/memory/`, a project that uses Verity keeps a knowledge graph. Its contents are typed nodes and edges that cover decisions, patterns, security constraints and gotchas. Browsing that graph, querying it and extending it are the work of `memory`, one of the components included in the Verity by Codacy plugin from the Claude marketplace.